Same-name setters handle optional fields in Anthropic's beta Rust SDK for the Claude API: the field `system` is set by the method `system`. Types that have several required fields provide `builder()` to begin and `build()` to finish. Writing a struct literal for one of the SDK's types is not an alternative, because it fails to compile. Here `params` is a `MessageCreateParams` receiving a system prompt:

```rust
let params = params.system("Be brief.");
```